Hoping to get `{}` into the outgoing JSON, the author of a choir-rehearsal planner in Go assigns a struct with nothing between its braces to a field of a Claude API request. The key never appears in the body.

Request fields in the Anthropic Go SDK follow the `omitzero` semantics of `encoding/json` in Go 1.24+, under which a tagged field at its zero value is skipped. An empty struct literal is a zero value, so the SDK treats the field as omitted. With illustrative types:

```go
p := anthropic.ExampleParams{
	ID:     "id_xxx",
	Origin: anthropic.Origin{}, // zero value, so not serialized
}
```

The developer can check a field in code instead of reading the marshaled bytes: `param.IsOmitted(any)` confirms the presence of any `omitzero` field, for example `param.IsOmitted(p.Origin)`.